`bioservices` and `gget` are multi-database Python toolkits that Claude Science, Anthropic's research app, can load as skills for exploratory work crossing several sources. `bioservices` covers 40+ services, among them UniProt, ChEMBL, PubChem, Reactome, QuickGO, KEGG, Ensembl, and BioMart, and is used for pathway analysis or ID mapping across many providers through one unified interface. `gget` covers 20+ databases, including Ensembl, UniProt, NCBI, ARCHS4, Enrichr, OpenTargets, PDB, AlphaFold, and BLAST, and suits quick one-liner lookups: gene info, enrichment, reference genome download, or a fast BLAST.